`maxEffortLevel`, which caps the effort level (depth of reasoning) of Claude Code sessions from v2.1.267 on, can go in any settings file: user, project, local or managed. Deploying it in managed settings enforces it for an organization. When several scopes set a cap, the lowest one applies. If the organization has also set an effort limit for a model, Claude Code uses the lower of that limit and the `maxEffortLevel` cap.